**Troubleshooting: a Safety Case Transcript doesn't look like the original call**

These entries cover Transcripts in Enterprise Frontier Safeguards (beta) on Claude Platform. A Transcript is the JSON copy of one message that reviewers read when Anthropic sends a Safety Case, which is a request to investigate a set of messages.

*The thinking blocks are gone, or an image has been replaced.* This is expected, because a Transcript is a readable copy and not an exact one. Thinking blocks are removed, MCP server tokens are redacted, and images or documents can show up as placeholders.

*The workspace value doesn't match our `wrkspc_` IDs.* The Transcript field `workspace_uuid` holds a UUID, so comparing it with a `wrkspc_` ID fails. A `null` there means that the message named no workspace.

*We can't find the user ID.* It is nested. The `metadata` parameter sent with the message appears within `request`, so read `request.metadata.user_id`.

*The user ID begins with `sesn_`.* The message came from a Claude Managed Agents session, and the value is that session's ID, not your own user ID. Such a Transcript also has `claude-managed-agents` in `request.model` and a `null` `response`.

*A parser for `request.messages` broke on a Managed Agents Transcript.* For those sessions the field is placeholder text, and its wording can change. Remove the parsing step for them.

*We want the Safety Notice to show the message instead.* A Safety Notice is a message from Anthropic about your Safety Cases or your organization. Its file has `schema_version`, `id` (starting with `rvn_`), `case_ids`, `kind.type`, `created_at`, `message` and `respond_by`. The `message` text runs to at most 2,000 characters and never quotes a Transcript, so reviewers must open the Transcript itself.